**`default_config` and `configs` in a mid-conversation `mcp_toolset`**

`default_config` and `configs` are settings of the `mcp_toolset` object, which offers an MCP connector server's tools in the Claude Messages API. Both remain valid when the toolset is placed in a `tool_addition` block of a mid-conversation system message (beta), because that object is identical to the one accepted in `tools`. The block identifies its server by name alone. A URL or token never appears in it, since `mcp_servers` holds those values.

```json
{
  "type": "tool_addition",
  "tool": {
    "type": "tool_definition",
    "definition": { "type": "mcp_toolset", "mcp_server_name": "calendar" }
  }
}
```